**Q: I remember background sessions failing instantly with EACCES during npm updates, and a coworker says it gives up after ten seconds. Which of us is right?**

You are each describing an older Claude Code version. Before v2.1.246, Claude Code failed immediately, with no waiting, if npm was replacing its binary when it tried to start the background service. From then until v2.1.257, the wait ended at ten seconds in every case, so `EACCES` still appeared while another Claude Code process was downloading an update.

From v2.1.257, an npm installation waits up to ten seconds, and up to two minutes while an npm install of Claude Code is visibly still running on the machine.